**My understanding is that the Phished connector for Claude reaches tenant configuration as well, including SMTP and SSO setup. Is that correct?**

That is correct for creating configuration. Among the tools of the Phished connector for Claude are four that add settings to a Phished tenant. The create-smtp-profile tool makes an SMTP profile, and create-sso-configuration makes an SSO configuration. Domains are added with create-domain, and an entry on the allow or block list is added with create-allow-block-list-entry. Phished's listing in the Claude Marketplace names all four, and it says more broadly that the Phished MCP server gives access to all endpoints in the Phished API.